Economic indicators, yield curves and swap spreads appear together on the macro and rates dashboard that the LSEG Financial Analytics Plugin assembles from LSEG financial data and analytics; the command that builds it is `/macro-rates`. Knowledge of macro indicators, the shapes that yield curves take, real rates and financial conditions is held in the plugin's skill named `macro-rates-monitor`.